One change fixes two different session-creation failures in Claude Managed Agents (beta): leave the `async_tools` field out of the request. It works when the message includes `does not support async tools`, which points to a model, and when it includes `is not available for this session`, which points to what Anthropic offers. Both failures have the status 400 and carry the error code `async_tools_unsupported`.